**Preventing stale or shallow schema search**

When Claude writes SQL from schema details retrieved out of a vector database, that store has to match the live database and surface relevant tables. To keep it matched, build a process that updates the vector database whenever a schema changes. To make matches more relevant, try embedding how tables relate to each other and how they are used, in addition to their names. The Claude Cookbook guide "Text to SQL with Claude" (September 23, 2024) lists these ideas for RAG-based systems as regular updates and context-aware embeddings.